A QA engineer needs tests for six unrelated components of a web app, and her single coding agent works through them one by one. She wonders whether several helpers could shorten the wait. Anthropic's January 23, 2026 article "Building multi-agent systems: When and how to use them" says parallel subagents, agents with separate contexts running concurrently, can provide substantial speedups when a task naturally decomposes into independent pieces. Its examples are research across multiple sources and tests for multiple components.

Independence is the condition, and her six components qualify only if each can be handled without the others. Anthropic also cautions that multi-agent systems typically use 3 to 10 times more tokens and often take longer overall than single-agent systems because total computation increases, and it describes the primary benefit of parallelization as thoroughness, not speed.